**Q: I administer Claude Code for our engineers. How do I make `Read` deny rules stick so nobody can switch them off in their own config?**

Set them in managed settings. `Read` deny rules are entries in `permissions.deny`, such as `Read(./**/vendor/**/*)`, that block Claude from opening matching files. Rules placed in managed settings apply to everyone, are enforced in every session, and cannot be overridden by user or project settings.

The other two locations have narrower reach: a committed `.claude/settings.json` shares rules with people working in one repository, and `.claude/settings.local.json` applies them to a single person. Keep in mind what the rules cover in any location: Claude's built-in file tools are covered, while a Bash `grep -r` or `find` over a directory with denied files still includes them in its output.